Each time a newer model comes out, a platform engineer faces the same worry: switching might improve some things and quietly break others. He wants a repeatable check to run before deciding.

Cresta handles this for Conductor, its agent builder on the Claude Agent SDK, by measuring how well Conductor builds agents. It runs Conductor through a set of build tasks: build a new agent, write a test case for one, change an agent that already exists, and perform root cause analysis. Those tasks double as a safety net. When a new Claude model is launched or the Conductor framework is updated, Cresta reruns its evaluations with the same tasks and the same scoring. That identifies what improved and what still needs work before anyone commits to the change.